# Errata for our internal wiki page on Managed Agents

Four statements on the wiki page about Claude Managed Agents (beta) were wrong. Method paths are in Python spelling.

**Printed:** "Define agents by running the setup script that posts to the REST API."
**Corrected:** Agent and environment definitions belong in version-controlled files, synced with `ant apply`, a command of the Anthropic CLI. That route is the recommended one for most users. The REST endpoints are the layer that the CLI and the SDKs both drive.

**Printed:** "Every resource can be deleted."
**Corrected:** Removal depends on the type.

| Removal methods listed | Resources |
| --- | --- |
| `archive` only | agents, session threads, deployments |
| `delete` only | session resources, memories |
| both | environments, sessions, vaults, credentials, memory stores |
| neither (`redact` only) | memory versions |

Archiving an agent is permanent. The agent turns read-only, new sessions cannot reference it, and no unarchive operation exists.

**Printed:** "To fix a memory, edit its latest version."
**Corrected:** Edits go through `client.beta.memory_stores.memories`, which offers `create`, `retrieve`, `update`, `list` and `delete`. Versions, at `client.beta.memory_stores.memory_versions`, support `list`, `retrieve` and `redact`; they cannot be created or updated directly.

**Printed:** "Send `anthropic-beta: managed-agents-2026-04-01` on everything."
**Corrected:** That value covers agents, environments, sessions, vaults, deployments and deployment runs. Memory stores use `agent-memory-2026-07-22` in its place, and sending the two together on a memory store request returns a 400. The Files and Skills APIs are out of beta and need no beta value.